**Q: One of Claude's searches came back with a long list of pages, and another returned an `unavailable` error. How does each one show up on my bill?**

The long list is a single use. With the web search tool, each search counts as one use no matter how many results it returns, and the Claude API charges $10 USD per 1,000 searches. The result content still counts as input tokens, which are charged separately.

The failed search isn't billed: a web search that ends in an error carries no search charge. You can recognize one by its `web_search_tool_result` block, whose `content` is a single `web_search_tool_result_error` object with an `error_code`, even though the HTTP status is 200.